**Device and Drug Pathways Compared in the clinical-trial-protocol Skill**

Section 10.6, "Safety Oversight", of a protocol drafted with the clinical-trial-protocol skill (Anthropic's anthropics/healthcare repository) follows 21 CFR 812 for devices and 21 CFR 312 for drugs. Devices use an investigational device exemption (IDE) and drugs use an investigational new drug application (IND). The skill's guidance describes three routes, and its output is a preliminary protocol.

| | Significant Risk (SR) device | Non-Significant Risk (NSR) device | Phase 2 or 3 drug |
|---|---|---|---|
| What qualifies | Implants, life-support, or substantial diagnostic/therapeutic importance | Does not meet SR criteria | Drug study under 21 CFR 312 |
| Filing | Full IDE | Abbreviated IDE | IND |
| FDA role | 30-day review and approval | May audit | 30-day review; may proceed if no hold |
| Institutional review board (IRB) | Approval after the FDA step | Approval with NSR determination | Approval |
| Other duties listed | Investigational labeling, annual FDA reports, safety reports | None listed beyond IRB approval | Informed consent (21 CFR 50), safety reports, annual reports |

Order matters on the device side. An SR study moves from IDE submission to IRB approval and only then begins, while an NSR study begins once the IRB approves it with the NSR determination.

Device class is a guide to the route but does not settle it. Class III devices are usually SR and require premarket approval (PMA), Class II devices can be SR or NSR, and Class I devices are usually exempt unless SR. A device on the 510(k) pathway leverages predicate device safety data and justifies a similar profile.

For drugs, unexpected related serious adverse events carry a 15-day report and fatal or life-threatening ones a 7-day report. Annual reports cover safety, progress, amendments and investigator's brochure (IB) updates.